**Q: I assumed SSH sessions in Claude Desktop sync the repo to my laptop and run commands locally. Is that how it works?**

No, the work happens on the host. In an SSH remote session in Claude Desktop on third-party (3P), available in version 1.40609.0 or later, Claude Desktop places a remote server on the host, and that server starts the Claude Code engine there. The engine gets the policy from your organization's managed configuration, plus the inference credential that Claude Desktop passes, if it passes one.

Every file read, edit, shell command, and git operation runs on the host, in the working directory you chose there. The session's interface stays on your device.